When users signing in to Claude through PingOne or PingFederate report an email mismatch error in the Claude Code CLI, a "Check which account you're signed in to" prompt whose SSO callback email differs from the one they typed, or the message "Account creation is blocked", suspect that SCIM provisioning and SSO are sending different emails. Ending up in a free personal account points the same way, though that happens only when organization creation is unrestricted. These are the symptoms of the Ping Identity SSO/SCIM email mismatch in Enterprise plans and Console organizations using SCIM.